Ruth administers Claude for her company. A developer hands her a plugin that works in Claude Code, but staff on claude.ai and in Cowork can't get it installed, even though she distributes it through the organization's settings.

She should check the plugin's root for a `bin/` folder. In Claude Code, that directory holds executables that go on the `PATH` of the Bash tool's shell, so Claude can run them as bare commands. claude.ai and Cowork don't install a plugin that has a top-level `bin/` directory. Distributing the plugin through claude.ai organization settings makes no exception to this rule.

If the plugin must reach people on claude.ai or in Cowork, Ruth needs the developer to supply a version without a top-level `bin/` directory.